You want a record of exactly which scheduled deployments you paused during a Kubernetes restore of self-hosted Claude Managed Agents. One SQL statement does the pausing and produces that record, for backups from release 0.20.0 or later. Run it before a server starts, on the restored `<database>` with the login `<role>` from your connection string:

```sql
UPDATE deployments SET paused = TRUE, next_run_at = NULL
  WHERE archived_at IS NULL AND NOT paused RETURNING id;
```

Archived deployments and ones that were already paused are left alone. The `RETURNING id` clause prints the affected IDs, so keep a copy of that list.